**"Delete what Claude has learned about my writing": what it removes**

"Delete what Claude has learned about my writing" appears under "Writing style" in the Claude for Outlook settings. On that device, it deletes the user's writing style guide, scratchpad, saved edits to drafts, and draft preferences from the local `claude-mail-style` store. It also empties the Writing style field, including text the user typed there. Memory notes are not deleted. Saved conversations stay too, and they can hold scratchpad text and proposed writing style changes from earlier messages. Anything already sent to the model endpoint cannot be deleted by this action.